**Q: Devs are sending me `one of these is missing, too long, or can't be used` followed by names like `clientId, clientSecret, scopes`. Those aren't labels in the Enterprise Admin Console. Which fields does Claude Code mean?**

The names after the colon map to fields on the **Connection** page.

- **`clientId, clientSecret, scopes`** concerns in-app Google sign-in. Fill in **Google OAuth client ID** and **Google OAuth client secret**, and check **Google OAuth scopes**.
- **`tenantId, clientId, authFlow`** concerns in-app Entra ID sign-in. Fill in **Entra ID tenant ID** and **Entra ID client ID**. For the tenant ID, use the **Directory (tenant) ID** of your app registration.

Claude Code keeps refusing developers' prompts until you correct those fields.